**An app with a recap and a chat needs two answers**

One app can hold both a fixed recap, whose instructions only the developer writes, and an open chat, where customers ask Claude for anything and get open-ended replies. No single label describes the whole app, because Claude Platform's classification is done separately for every offering in a product. The open chat comes out promptable, and the fixed recap comes out non-promptable, the term for an offering that reliably limits instructions, output, or both.